**`launchctl setenv` and `NODE_EXTRA_CA_CERTS`**

`launchctl setenv` has no effect on Claude Desktop when it is used to set `NODE_EXTRA_CA_CERTS` on macOS. That variable names a PEM file of private CA certificates for the agent, the Claude Code engine that runs sessions in Claude Desktop on 3P (third-party inference). Set it in the `env` block of Claude Code managed settings instead (Claude Desktop 4.16336.0 or later), then quit and reopen the app:

```json
{
  "env": {
    "NODE_EXTRA_CA_CERTS": "/Library/Application Support/ClaudeCode/corp-ca.pem"
  },
  "parentSettingsBehavior": "merge"
}
```